**Reaching outside APIs and the server logs**

For a message to show up in the server logs of Anthropic's Email Agent Demo, an action passes the text and one of three levels, "info", "warn" or "error", to `context.log`. For data from an external API, the action awaits `context.fetch` with the URL and can then parse the response as JSON.

```typescript
const response = await context.fetch("https://api.example.com/data");
const data = await response.json();
context.log("Warning message", "warn");
```

Both calls are made on `ActionContext`, whose methods the demo's `action-creator` skill documents for writing one-click email actions.